**Q: We pull Chat and Cowork unified usage from the Claude Enterprise Analytics API. I've always treated a "session" as a chat that moved into a Cowork sandbox. Is that still right?**

That was the previous rule. Under it, a chat counted as a session after it moved into a Cowork cloud session (a sandbox where Claude runs code), including on later days, and uploading some types of files could cause the move.

The rule announced on November 20, 2026 depends on what Claude does in the chat. A session starts the first time on a UTC day that Claude successfully runs a Bash command, creates a file, or edits a file there, and it ends when that UTC day ends. The new rule reaches chats gradually.